**What's a "project" in Claude Code, and which plans get it?**

A project is a single, continuing conversation that you hold at claude.ai/code or in the desktop app. From that conversation, Claude launches parallel sessions known as threads, passes the project's instructions to every thread, and shows you which threads are waiting on you. The threads run in the cloud, though you can ask for them to run on your own computer through Remote Control. As for availability, projects are in public beta and are offered on five plans: Pro, Max, Ultra, Team, and Enterprise.